**Language-by-language reference: Skills API namespaces in the Claude SDKs**

The Skills API manages Agent Skills, the folders of instructions and scripts that extend Claude. Each SDK reaches it through two namespaces. The non-beta one replaces the beta one when an integration migrates off the `skills-2025-10-02` header. The last column gives the release from which the beta namespace stops sending that header.

| SDK | Non-beta namespace | Beta namespace | Header dropped from |
| --- | --- | --- | --- |
| Python | `client.skills` | `client.beta.skills` | 1.2.0 |
| TypeScript | `client.skills` | `client.beta.skills` | 0.122.0 |
| Ruby | `client.skills` | `client.beta.skills` | 1.67.0 |
| Go | `client.Skills` | `client.Beta.Skills` | 1.68.0 |
| C# | `client.Skills` | `client.Beta.Skills` | 12.44.0 |
| Java | `client.skills()` | `client.beta().skills()` | 2.59.0 |
| PHP | `$client->skills` | `$client->beta->skills` | 0.45.0 |

Rust spells the two namespaces as Java does.

**Before the listed release.** The beta namespace sends `skills-2025-10-02` on its own, so an empty list of beta names does not remove it. These releases are typed to the beta response shapes, which makes them the ones to stay on while code depends on those types and has not been migrated.

**From the listed release.** The beta namespace returns the same shapes as the non-beta one, and a migrated integration may keep calling it. Its types are `BetaSkill`, `BetaSkillVersion`, `BetaDeletedSkill` and `BetaDeletedSkillVersion`. PHP differs for the two version types, which are `SkillVersion` and `DeletedSkillVersion`. To use a Skills feature that is in beta, pass its beta name through `betas`, written `Betas` in C# and Go, `.addBeta()` in Java and `.add_beta()` in Rust.